The stop reason `schema_enforcement_failed` signals that a Claude Sonnet 5.6 response didn't match your schema. It is rare, and it applies to both structured outputs and strict tool use. Earlier Sonnet models and the Haiku models that you might migrate from don't return it, so existing code needs a new branch. That branch should throw the response away and retry, with a cap on the number of attempts. On Amazon Bedrock, the mismatch comes back as an error in place of this stop reason.